Three tax matters need an owner before a company makes its first hire in a new country: analyzing the risk of creating a permanent establishment (PE), deciding whether tax rules require the company to set up an entity, and advising on the local tax treatment of equity. All three go to tax counsel under the international-expansion skill, part of the employment-legal plugin in Anthropic's claude-for-legal repository, which treats tax counsel's involvement as always required ahead of that first hire.